Anthropic describes the Claude Marketplace, announced September 23, 2026, as serving two audiences. For customers, the company says it provides a single destination to find the right tools and services, and it is where teams find what they need to expand how they use Claude. For builders and partners, Anthropic says it offers an easier way to reach teams that use Claude.